**How do I tell Claude "that call was malformed, try again" from inside my Python desktop code?**

Raise `ToolError` with a message that describes the problem. In the computer toolset (beta, Python and TypeScript Claude SDKs), Claude reads that message and can send a corrected call. TypeScript drivers throw the same error, imported from `@anthropic-ai/sdk/helpers/beta/toolsets`.

```python
from anthropic.tools import ToolError

def check_point(coordinate: list[int]) -> None:
    x, y = coordinate
    if not (0 <= x < 1280 and 0 <= y < 720):
        raise ToolError(f"[{x}, {y}] is outside the 1280x720 screenshot")
```

This helper assumes that your screenshots are 1280x720. Checks like it belong in your driver, the class that operates the desktop. Don't rely on the SDK to check a call's input: inspect each field you use, and refuse any call you can't run.